Checking that a new link opens the intended directory and prompt does not require adding it to a runbook or dashboard first. From a shell, pass the link to the operating system's URL-opening command, which on macOS is the built-in `open`:

```bash
open "claude-cli://open"
```

The browser's address bar also accepts a pasted link. These are the two quick ways to try a Claude Code deep link.